**The tool result event in Claude Code telemetry**

Claude Code can export telemetry through OpenTelemetry (OTel), sending events over the logs/events protocol. One of these events, `claude_code.tool_result`, is written each time a tool finishes executing. Its `event.name` attribute is `"tool_result"`.

The basic record says what ran and how it went. `tool_name` names the tool, and `duration_ms` gives the execution time in milliseconds. `success` holds the string `"true"` or `"false"`, so a filter should compare it with a string. Two attributes measure volume: `tool_input_size_bytes` is the size of the input after JSON serialization, and `tool_result_size_bytes` is the size of what came back. Calls to MCP tools also carry `mcp_server_scope`, the scope identifier of the MCP server.

Every invocation has a unique `tool_use_id`. Claude Code passes the same value to hooks, which means a record saved by a hook can be matched to the OTel event for the same call.

A failed tool still produces a result event. Its `error_type` gives a category such as `"Error:ENOENT"` or `"ShellError"`. The complete message appears in `error`, but only when the environment variable `OTEL_LOG_TOOL_DETAILS=1` is set.

Rejected calls behave differently: the tool never runs, so no result event exists. For that reason `decision_type` on this event is always `"accept"`. The companion attribute `decision_source` tells where the permission decision came from, and it takes one of four values:

- `"config"`
- `"hook"`
- `"user_permanent"`
- `"user_temporary"`

The sources `"user_abort"` and `"user_reject"` apply only to rejections and are never seen on a tool result. Rejections are reported by the separate tool decision event.